**`skills` and `mcp_servers` on a listed agent**

`skills` and `mcp_servers` are arrays on each agent in the List Agents (`GET /v1/agents`) example response from the Claude API's Managed Agents beta. A `skills` entry has `skill_id`, `type` and `version`; the sample shows the Anthropic skill `xlsx` and a custom skill whose ID starts with `skill_`. An `mcp_servers` entry has a `name`, the `type` `"url"` and a `url`.

```json
"skills": [
  {"skill_id": "xlsx", "type": "anthropic", "version": "1"},
  {"skill_id": "skill_011CZkZFNu9hAbo3jZPRgTmx", "type": "custom", "version": "2"}
],
"mcp_servers": [
  {"name": "example-mcp", "type": "url", "url": "https://example-server.modelcontextprotocol.io/sse"}
]
```